`OutboundWebIdentityFederationDisabledException` is the error that the AWS STS `GetWebIdentityToken` API raises when Outbound web identity federation has not been enabled for the AWS account. A workload using Workload Identity Federation (WIF) for the Claude API meets it when requesting its identity token from STS. The flag is account-level, is off by default, and is enabled under IAM > Account settings in the AWS console.